A veterinary clinic's booking assistant calls a tool to reserve a slot. Its developer has filled the top of the handler with hand-written checks that `petName` exists and that `clinic` is a string.

In the Claude TypeScript SDK, a tool defined with `betaZodTool` makes those checks unnecessary. The beta tool runner, `client.beta.messages.toolRunner`, validates each tool input against the Zod schema before it calls `run`, and it never calls `run` on input that fails. This matters when streaming, because the tolerant parser can let through input with missing or mistyped fields.

```typescript
import { betaZodTool } from "@anthropic-ai/sdk/helpers/beta/zod";
import { z } from "zod";

const bookSlot = betaZodTool({
  name: "book_slot",
  description: "Reserve an appointment for a pet",
  inputSchema: z.object({ petName: z.string(), clinic: z.string() }),
  run: async ({ petName, clinic }) => `Booked ${petName} at ${clinic}`,
});
```

Two cases remain. A truncated input can still pass the schema, and JSON that cannot be parsed at all rejects the `for await` loop.